"Stream first, then send" is the ordering rule for clients that drive a Claude Managed Agents session. The client opens the session's event stream, and only after that does it send the kickoff event, meaning the first event (such as a `user.message`) that sets the agent working. The rule holds for every session. In the reverse order, the agent may process the kickoff and emit its first events while no consumer is attached, and the client misses them.